Sofia, a student teacher, has an AI-drafted reading on the water cycle. It seems fine to her, but she cannot say what she checked to reach that opinion.

Ms. Okafor's Discernment checklist, from Claude Academy's "AI Fluency for K-12 Educators" course, gives her a defined review. Ms. Okafor is the 7th grade science teacher featured in the course's video "Creating high quality AI outputs", and Discernment means judging what an AI returns. The checklist asks four questions:

1. Is the content accurate for the subject area?
2. Is it at the right level for the learners, with key vocabulary or concepts introduced and supported?
3. Does it support what students will do with it and where the lesson needs to go?
4. Would anything land badly with these specific students?

Sofia reads the draft against each question and notes where it falls short.